**Q: In the Claude RAG cookbook's summary-indexing step, I assume the answer function uses the new summary-aware retriever. Which model call does it make?**

That assumption doesn't match the code. In the Claude Cookbook retrieval augmented generation (RAG) guide, published July 2, 2024, the Python function `answer_query_level_two(query, db)` as written builds its context with `retrieve_base(query, db)`. It does not call `retrieve_level_two`, the function that formats each chunk's heading, text and summary into `<document>` tags.

```python
documents, context = retrieve_base(query, db)
```

After placing the query and that context into a `prompt` string, it generates the answer with `claude-haiku-5-5` and a `max_tokens` of 2500, and returns the response text:

```python
response = client.messages.create(
    model="claude-haiku-5-5",
    max_tokens=2500,
    messages=[{"role": "user", "content": prompt}],
)
```